**Dating older Claude Code behavior around faulty permission rules**

Two older behaviors can be tied to Claude Code versions. If a permission rule with unmatched parentheses is reported as `Mismatched parentheses`, that wording was used before v2.1.260. Silent acceptance of path rules naming `Write`, `NotebookEdit`, `MultiEdit`, or `Glob`, such as `Write(docs/**)`, is older still: Claude Code took those rules with no warning at all before v2.1.210.